The CoinGecko connector for Claude handles past prices as well as live ones, and it does so in two ways. It can chart a coin's price history over any date range, and it can look up what a coin traded at on a specific past day. Both abilities are described in the connector's listing in the Claude marketplace on claude.com.